**Q: I found the UI State and Components Specification for the email agent in anthropics/claude-agent-sdk-demos. Can I assume all of it ships in the demo today?**

No. It is an undated design proposal for the Claude Agent SDK email agent demo, and every item on its implementation checklist is unchecked, so read it as a plan and not as a record of finished features. The idea is to store persistent UI state in a database and render it with React components in the chat. The work is split into five phases:

1. Core Infrastructure
2. Component System
3. WebSocket Integration
4. Frontend
5. Examples

The last phase calls for a financial dashboard, a package tracker and a task board, along with documentation and tutorials.